Worried that a summary might lose detail, the developer of a recipe-planning assistant puts the last few summarized messages back into the history, right after the summary. No error comes back, so the trick seems harmless.

It does damage. With on-demand compaction on the Claude API (beta `compact-2026-09-04`), the server condenses a set of messages into a `compaction` block, and once a request puts that block first, nothing else from those messages should remain. Re-sent messages can get through without an error, but the model then reads the same material twice: once as summary, once verbatim. On a model with preserved thinking, where replayed `thinking` blocks are checked against the conversation before them, the thinking inside the re-sent messages becomes invalid, and so does the thinking after them. The application has to drop every summarized message itself and keep only what was appended after the compaction request.